Which import provides `approve`? A new hire at a bakery chain asks this after copying a Java streaming loop for Claude Managed Agents into the nightly job that tidies supplier price lists. The compiler cannot find the method.

No import exists for it, because the developer writes `approve(event)`. It decides whether a tool call that paused with the evaluated permission `ASK` may run, either by asking a person or by applying the developer's own rule. When the run is unattended, as this overnight job is, it should deny. Its boolean result selects the confirmation that goes back to the session:

```java
var call = event.asAgentToolUse();
if (call.evaluatedPermission().equals(Optional.of(BetaManagedAgentsAgentEvaluatedPermission.ASK))) {
    client.beta().sessions().events().send(session.id(), EventSendParams.builder()
        .addEvent(BetaManagedAgentsUserToolConfirmationEventParams.builder()
            .toolUseId(call.id())
            .result(approve(event)
                ? BetaManagedAgentsUserToolConfirmationEventParams.Result.ALLOW
                : BetaManagedAgentsUserToolConfirmationEventParams.Result.DENY)
            .build())
        .build());
}
```